The binder-gauntlet skill, in the anthropics/life-sciences GitHub repository, guides Claude through validating de novo designed protein binders. Its Part C, titled Reporting, asks for two outputs. The first is a markdown dossier that covers nine topics and follows the template `references/dossier-template.md`. The second is a single per-design CSV file whose key is the binder sequence. Keying on the sequence lets each row be joined to whatever table already lists the designs.